Two lookups finish at once in Amara's greenhouse-monitoring server, and she wants to return both to the model together under a friendly heading.

Her Model Context Protocol (MCP) server uses sampling, which requests model generations through the client. Returning both results together is valid: `content` becomes an array of `tool_result` blocks, each with its own `toolUseId`.

```json
{
  "role": "user",
  "content": [
    {
      "type": "tool_result",
      "toolUseId": "call_123",
      "content": [{ "type": "text", "text": "Result 1" }]
    },
    {
      "type": "tool_result",
      "toolUseId": "call_456",
      "content": [{ "type": "text", "text": "Result 2" }]
    }
  ]
}
```

The heading has to go. Placing `{"type": "text", "text": "Here are the results:"}` in that array next to a `tool_result` block makes the message invalid, since such a message may contain only tool results.

Sampling is deprecated as of protocol version 2026-07-28: new implementations SHOULD NOT adopt it, and existing ones SHOULD migrate to direct LLM provider API integration.